**A new hire tried to accept her Claude organization invite a month after we sent it and it was dead. Is there an admin setting I missed?**

You didn't miss one. Organization invites expire after 21 days, and the expiration period isn't configurable, so it can be neither extended nor shortened. An invite sent a month ago is past that window.

If you manage invites with the Claude Admin API, schedule them so that people can accept within those 21 days. In a Claude Console organization, inviting a member counts as a sensitive action, which by default accepts only an access token with the `org:admin` scope. It's also good practice to delete pending invites you no longer need.